**Getting a month-end close agent running as a Claude Managed Agent**

To run an agent for accruals, roll-forwards and variance commentary as a Claude Managed Agent, a team working from anthropics/financial-services sets two environment variables first: `ANTHROPIC_API_KEY` and `GL_MCP_URL`. It then calls `deploy-managed-agent.sh` from inside `managed-agent-cookbooks/month-end-closer`, which is why the script path climbs two levels:

```bash
export ANTHROPIC_API_KEY=sk-ant-...
export GL_MCP_URL=...
../../scripts/deploy-managed-agent.sh month-end-closer
```

The slug passed to the script selects the Month-End Closer template. Anyone looking for sample steering events to send it will find them in `steering-examples.json`.